`auto` and `always_ask` are settings that can be placed on a custom tool in Claude Managed Agents. Both carry a prerequisite when the tool is served by SDK code in a self-hosted sandbox, an environment where tool execution happens on infrastructure you control. The SDK serving that tool must be upgraded first, and only then should `auto` or `always_ask` be set on it.